**Keep the token, drop the assistant message**

After appending a refusal's partial response to a retry and getting a 400 about the body, the next thing to try is the same request minus that assistant message, with the token still included. The added content may differ from what the API expects, or the API may not accept it. This step applies to the error ending in "does not match the original refused request", one of the `fallback_credit_token:` errors in Claude's fallback credit beta (`fallback-credit-2026-07-01`).